**Section 5.2 Exclusion Criteria (clinical-trial-protocol skill, Step 2)**

Section 5.2 of a protocol produced with the clinical-trial-protocol skill, in Anthropic's anthropics/healthcare repository, lists the exclusion criteria, the conditions that bar a person from enrolling. Step 2 tells Claude to write 15-30 numbered items across ten categories: prior therapy (3-5), active infections (2-3), pregnancy/nursing (1), intervention contraindications (3-5), cardiovascular (2-3), other comorbidities (3-5), concurrent medications (2-3), other malignancies (1-2), lab/functional (1-2) and logistical (1-2).